A freelancer plans to host a client's MCP server on Cloudflare by following a deployment guide. Before quoting the job, she asks which outside pieces the guide leans on that could have changed since it was written.

The guide is `deploy-cloudflare-workers.md`, a reference in the `build-mcp-server` skill of the mcp-server-dev plugin in Anthropic's claude-plugins-official repository. The skill's `versions.md` lists two version-sensitive items for it. One is Cloudflare's `agents` SDK with its `McpAgent` API. The other is the template path `cloudflare/ai/demos/remote-mcp-authless`. Both were last verified in 2026-03. For the template, `versions.md` supplies a check that it still exists:

```bash
gh api repos/cloudflare/ai/contents/demos/remote-mcp-authless/src/index.ts --jq '.sha'
```

The command asks GitHub for the template's `src/index.ts` and prints its `sha` field.